The `/market-trends` slash command in the research-agent demo of anthropics/claude-agent-sdk-demos has a "Research Approach" heading that tells the agent to spawn researchers. In this demo, a Researcher is a subagent that gathers information from the web. The instruction names four kinds of material:

```markdown
Spawn researchers for:
- Industry reports and analysis
- News and recent developments
- Expert commentary and predictions
- Data and statistics
```